`requires_action` can hide a budget pause in Claude Managed Agents. If one thread waits on a tool ask (an approval or a tool result owed by the client) while a different thread is paused at the cap, the session-level `stop_reason` is `requires_action` and not `budget_reached`. The client responds in the ordinary way, for example with `user.tool_confirmation` or `user.custom_tool_result`. Doing so is fine at the cap, because settling the ask does not trigger a model request.